The Claude Tag spend heads-up is a warning that Claude can post in Slack before a spend limit is reached. It comes in two forms. For the organization limit it starts "Heads up — your organization has used N% of its monthly Claude Tag spend limit." For a channel limit it starts "Heads up — this channel has used N% of its monthly Claude Tag spend limit." In both, N is the percentage of the monthly limit used so far.